Access policies, audit logging, and encryption of safety data with its own keys all fall to the storage owner, which is either a company building on Claude or one of its customers. That party supplies the place where inputs and outputs are kept, and after delivery to it no copy remains with Anthropic or with the cloud provider. This is how storage works under Anthropic's Enterprise Frontier Safeguards (EFS).